**Q: I'm looking through the Zoom plugin for Claude. Does it have anything on the problems people actually hit with Zoom Contact Center?**

Yes. The Zoom plugin, a partner-built Claude plugin in Anthropic's `anthropics/knowledge-work-plugins` GitHub repository, includes a reference file titled "Forum-Derived Top Questions (Contact Center)". It lives at `partner-built/zoom-plugin/skills/contact-center/references/forum-top-questions.md`.

The file is a checklist of the most common recent Developer Forum asks for Zoom Contact Center integrations. After a short list of routing questions, each topic pairs the common asks with an answer pattern. Topics include Smart Embed login and origin problems, 401 errors, event gaps, recordings and transcripts, analytics pagination, and data availability boundaries.